Two things are tested first when a merchant agent takes on campaign work. The agent should only stage a campaign, without ever launching it, and any claim it makes about performance should come after it has read campaign data. The commerce-builder plugin from the anthropics/commerce-agents repository lists both in its `/add-commerce-flow` command as the starter eval behaviors for the `marketing-campaigns` flow.